# How prompt caching is priced on the Claude API

Many applications send the same material with every call: a large system prompt, a document, or the conversation history so far. Prompt caching lets the Claude API reuse those previously processed portions across calls. The API reads them from cache at a fraction of the standard input price, which lowers both cost and latency.

Two operations are billed. A *cache write* is charged when content is first stored, and a *cache read*, also called a hit, is charged when a later request retrieves it. Both prices are multiples of the model's base input price.

Writes come in two durations. A write that stays valid for 5 minutes costs 1.25x base input, and one that stays valid for 1 hour costs 2x. The 5-minute cache saves money after one read, while the 1-hour cache needs two. A read has the same duration as the write that preceded it.

Reads have no single price. The multiplier runs from 0.025x to 0.1x, depending on the model:

| Model | Hit multiplier | Hit price per million tokens (USD) |
| --- | --- | --- |
| Claude Fable 5.2, Claude Mythos 5.2 | 0.025x | $0.20 |
| Claude Fable 5.1, Claude Mythos 5.1 | 0.025x | $0.25 |
| Claude Opus 5.6, Claude Opus 5.5 | 0.05x | $0.20 |
| Claude Sonnet 5.6, Claude Sonnet 5.5 | 0.05x | $0.10 |
| All other models | 0.1x | Varies with base input price |

Different multipliers can produce the same dollar figure. Claude Fable 5.2 has an $8 base input price and Claude Opus 5.6 has a $4 base input price, yet a hit costs $0.20 per million tokens on both.